Serving many MCP clients, the connection components that AI applications create, is the typical pattern for a remote Model Context Protocol (MCP) server, and such a server uses the Streamable HTTP transport. Serving just one client is what usually happens with a local server, which communicates over standard input/output streams through the STDIO transport. Both patterns describe what is typical for each transport.